School office software from a small vendor gives Claude 18 tools, covering timetables, room bookings, bus routes and lunch menus. Its developer would like a rough idea of how far token use could fall if Claude chained those tools in code.

Production traffic on the Claude API offers a reference. Requests whose `tools` array holds 10 to 49 tool definitions typically save 20 to 40 percent of tokens once programmatic tool calling is enabled. That feature lets Claude call your tools from a script in a code execution container, with only the final output entering its context. Eighteen tools falls inside the range.

The figure is typical rather than promised, because real savings depend on workload shape. Compare billed input tokens with and without `allowed_callers` on representative traffic. The code execution tool at version `code_execution_20260120` or later is required, along with a supporting model such as `claude-sonnet-5`.